**Doesn't Claude warn me if my IP allowlist would cut off our CI runners? I figured it checks recent traffic before saving.**

It doesn't look at your other traffic. When you save the IP allowlist (a beta feature of Claude Platform and Claude Enterprise organizations), the settings page tests one thing: whether the address you're connecting from right now is on the list. Your servers, your teammates and whatever address you might have tomorrow are outside that test.

Do the inventory yourself before saving. Gather the public IPv4 and IPv6 addresses of your data centers, CI systems, offices, VPNs, proxies and the workers of any self-hosted sandboxes. A CI runner left off the list will have its covered API requests rejected even though the save went through cleanly.